**Memo to a reviewer: what an agent written by a workflow can reach**

You asked what happens when our Claude Managed Agents (beta) agent starts agents that nobody on the team configured. With dynamic workflows turned on, the session agent (the agent the session runs) writes a program, the workflow, and that program can define agents of its own. These are inline agents.

**How to spot one.** Read the `agent` field on the thread (`Agent` in C# and Go). An inline agent shows `type` `inline`, with no `id` and no `version`. A thread running an agent from the `predefined_agents` list of `workflows` in `multiagent` shows that agent's `id` and `version` instead. A subagent we listed shows both as well.

**What the workflow writes.** The system prompt comes from the workflow, so the session agent's prompt isn't the one in effect on that thread. The workflow also supplies the name and description. If it gives no name, the server assigns one.

**What comes from the session agent.** The model is the session agent's model. The tools, MCP servers, and skills are a subset of the session agent's, and every tool keeps its permission policy. An inline agent receives the full set, but the API doesn't guarantee that, so our code shouldn't depend on it.

**Credentials and files.** An inline agent calls its MCP servers with the credentials the session resolves for them. All of a run's threads work in the session's sandbox and see the same files, including the files of any memory store the session mounts. Conversation history is the exception: each thread keeps its own.